# Review: an onboarding note about Claude Code's footer badges

A teammate drafted these lines for developers who run Claude Code over SSH in tmux. They cover the footer badge that shows the state of a branch's open pull request or merge request.

```text
1. Over SSH the PR badge falls back to plain text automatically.
2. If your GitHub token is missing, the footer always tells you.
3. A green MR badge on GitLab means that a reviewer approved it.
4. Push your branch to refresh the MR badge.
```

**Line 1 is backwards.** Claude Code renders the PR badge as a hyperlink even when it can't detect hyperlink support, which is common over SSH and in tmux. Anyone who wants plain text has to ask for it:

```bash
FORCE_HYPERLINK=0 claude
```

**Line 2 overstates.** Hints appear only for github.com and for a GitHub Enterprise host set as `GH_HOST`. With no token there, the footer reads `install gh for PR status` if the `gh` CLI is absent, or `gh auth login for PR status` if it's present. For any other GitHub host, a missing token leaves no badge and no hint, and the fix is `gh auth login --hostname <host>`.

**Line 3 confuses the two platforms.** On the `MR !N` badge (Claude Code v2.1.234 or later), green means that GitLab reports the merge request as mergeable. Gray marks a draft, and yellow stands for every other open state.

**Line 4 is right but incomplete.** A `git push` that succeeds in the session refreshes the badge, and so does a successful `glab mr` command that changes the merge request, such as `glab mr create` or `glab mr merge`. Add that the badge disappears after a merge or close.